Omar works in corporate strategy, and his director wanted one spreadsheet lining up companies across their industry, with operating measures and not just share prices. He looked through the Daloopa plugin in the Claude marketplace and stopped at comp-sheet. The listing says this skill will "Build an industry comp sheet Excel model with deep operational KPIs." A comp sheet sets comparable companies side by side, and KPIs are key performance indicators, the measures of how a business operates. The output is an Excel model, the format the director had requested. Omar almost picked comps because of the similar name, but that Daloopa skill is a trading comparables analysis with peer multiples and implied valuation. For an industry workbook centered on operational KPIs, comp-sheet was the match.